**Real-time updates in the email agent demo's UI state system**

Real-time updates are part of the UI State and Components Specification, a design for the email agent demo in the `anthropics/claude-agent-sdk-demos` repository. UI state is the persistent, structured data that the agent's actions and listeners update. When it changes, the change propagates immediately to all connected clients, with the update broadcast over WebSocket. Components, the React views that render UI state in the chat interface, automatically re-render when their state changes.